**I have an archive of about 600,000 words. Will it fit in Claude Opus 4.8's million-token window in one go?**

Probably not. The current Claude tokenizer, which arrived with Claude Opus 4.7, fits roughly 555k words in 1M tokens, or about 2.5M Unicode characters. By that estimate a 600,000-word archive overshoots the 1M-token context window of Claude Opus 4.8.

You may have expected it to fit because models from before Claude Opus 4.7 packed about 750k words into 1M tokens. That older ratio overstates the capacity on the current tokenizer. Both numbers are approximations, so use the character figure as a second check: count the archive's Unicode characters and compare the total with 2.5M.